A trivia-game studio generates questions through the Claude API from a Go worker. After hitting 429 Too Many Requests responses, a developer adds a fixed sleep and resend, then spends an afternoon guessing how long the pause should be.

The Anthropic Go SDK chooses the pause itself when it retries. If the response carries a `retry-after` header, the SDK waits as long as that header says before the next attempt. Otherwise it uses a short exponential backoff, meaning the delay grows from one attempt to the next.

Since `client.Messages.New()` treats 429 as a retryable status and retries up to two times by default, the developer can delete the sleep code. One related detail affects the worker's deadline: a timeout on the Go context covers the whole call, including all retries, and doesn't start over with each attempt.